In spring 2025, a ceramic artist who sold her work online was filling in her calendar and wanted to know when the second estimated tax payment of the year had to be made. The quarterly estimate example in tax-season-organizer, a skill in Anthropic's Small Business plugin, gives June 16, 2025 as the due date of the Q2 2025 estimated tax payment.

The date appears beside the payment amount in the summary prepared for Sarah, the example's made-up sole proprietor, on April 24, 2025:

```
Remaining:             USD 47,097 ÷ 3 quarters = **~USD 15,700 due by June 16, 2025**
```

The dollar amount belongs to Sarah's figures alone, and the date is the example's date for Q2 of 2025 specifically. The summary is marked "For review by your accountant", so the artist could confirm the date along with her own amount.